**Gateway base URL in Claude Desktop on 3P**

**Gateway base URL** is the field on the **Gateway credentials** card where Claude Desktop on third-party (3P) receives the address of a self-hosted LLM gateway. The value must not end in `/v1`, because the app adds `/v1/messages` itself. A correct entry looks like this:

```
https://llm-gateway.example.corp
```

The card is in the configuration window under **Developer > Configure Third-Party Inference…**.